Teams running claude-sonnet-5-5 or claude-sonnet-5-6 can have a refusal retried on another model by the API, and so can teams on claude-opus-5, claude-opus-5-5, claude-opus-5-6, claude-mythos-5-1, claude-mythos-5-2, claude-fable-5, claude-fable-5-1 or claude-fable-5-2. The capability is offered as a beta through Claude Models on Google Cloud (Anthropic managed) and through the Claude API. It is called server-side fallback, and its beta header is `server-side-fallback-2026-07-01`.